An office manager at a landscaping company has to put one advertising figure at the top of the monthly summary for the owner. The biggest and most flattering number is how many times the ads were shown.

That figure is impressions, and the diagnostics reference of the ad-manager skill in Anthropic's Small Business plugin rules it out as a headline. Its instruction to Claude reads: "Lead with cost per result when tracking exists. Lead with cost per closed job when the CRM can supply it. Never lead with impressions."

The reasoning follows from how the reference rates each metric. Impressions reward cheap, worthless audiences. Cost per result is the working number, and cost per closed job is the number that matters, though it needs CRM (customer record system) data. If the landscaper's CRM can supply closed jobs, that cost goes first. With only conversion tracking in place, cost per result does.